**Q: My script reads `user.email_address` from the Claude compliance project document metadata and crashed on one document because `user` was null. How can a document have no author?**

The `user` field returned by `GET /v1/compliance/apps/projects/documents/{document_id}/metadata` in the Claude API is an object or null. When present, it describes the document's creator with two strings: `id`, a tagged user ID such as `user_01WxYzAbCdEfGhJkMnPqRsTu`, and `email_address`. It comes back null in two situations. Either the creator's account has been deleted, or the creator is no longer a member of an organization that your key may read. Test `user` for null before reading `id` or `email_address` from it.